`SDKToolProgressMessage` reports progress in the TypeScript Agent SDK: it is emitted periodically while a tool is executing. Its `type` is `"tool_progress"`. Six other fields are always present: `tool_use_id`, `tool_name`, `parent_tool_use_id`, `elapsed_time_seconds`, `uuid` and `session_id`. The value of `parent_tool_use_id` is either a string or null. Four fields are optional: `task_id`, `heartbeat`, `subagent_type` and `subagent_retry`.

```typescript
type SDKToolProgressMessage = {
  type: "tool_progress";
  tool_use_id: string;
  tool_name: string;
  parent_tool_use_id: string | null;
  elapsed_time_seconds: number;
  task_id?: string;
  heartbeat?: boolean;
  subagent_type?: string;
  subagent_retry?: {
    agent_id: string;
    attempt: number;
    max_retries: number;
    retry_delay_ms: number;
    error_status: number | null;
    error_category: string;
  };
  uuid: UUID;
  session_id: string;
};
```